The ticket assigned to a developer on a freight-quoting product is one line long: turn on asynchronous tool handling for the agent's runs. She has been scrolling through the code that defines the agent and its tool settings, looking for a place to flip a boolean.

The place to edit is the code that starts each run. In Claude Managed Agents, the C# SDK enables async tools on a session through the `AsyncTools` property of the beta method `client.Beta.Sessions.Create`. The value is an object, `BetaManagedAgentsSessionAsyncToolsEnabledParams`, constructed with no arguments.

```csharp
using Anthropic.Models.Beta.Sessions;

var session = await client.Beta.Sessions.Create(new()
{
    Agent = agent.ID,
    EnvironmentID = environment.ID,
    AsyncTools = new BetaManagedAgentsSessionAsyncToolsEnabledParams(),
});
```

`agent` and `environment` refer to the previously created agent and environment. The SDK attaches the beta header for this method on its own.